Anthropic's Claude Science product guide covers which Claude surface, meaning which product in the Claude family, to use when. It then goes deep on deploying Claude Science, Anthropic's beta application for life science, inside a research organization, with customer examples and a rollout roadmap. The guide states that items highlighted as being on Anthropic's roadmap are subject to change and do not represent a commitment.